Every afternoon Ingrid deletes leftover Kubernetes Jobs by hand so that colleagues returning to earlier coding sessions can get a machine again. Her launch script names each Job after the session, and it lingers to watch the Job come up.

The lasting fix is in her `spawn-runner` hook, the script that the orchestrator of a Claude Code self-hosted environment (public beta, Team and Enterprise plans) runs for each spawn request. A session's ID repeats on every re-request, while `CLAUDE_RUNNER_ORDER_ID` is unique per spawn request and safe for Kubernetes resource names. She should build each workload name or dedup key from the order ID:

```bash
name="runner-${CLAUDE_RUNNER_ORDER_ID}"
```

Since her hook waits, she should also make it exit once it has submitted the workload, because a waiting hook delays its orchestrator's next hooks.